Rewriting the request body won't clear a 400 from Mythos 5.2 or Fable 5.1 if the message says "In order to access this model, your organization or workspace must have data retention enabled." That `invalid_request_error` hits all Claude API requests to Fable 5, 5.1 and 5.2 and Mythos 5, 5.1 and 5.2, flawless ones too, whenever data is kept for less than 30 days. Look first at how long the organization or workspace retains data. A common form of the problem is zero data retention (ZDR), which needs express authorization from Anthropic.